Managed Agents paired with the Files API runs on three platforms: the Claude API, Claude Platform on AWS, and Claude Models on Google Cloud (Anthropic managed). Any model works on each of them. The pairing lets a session mount uploads read-only under `/mnt/session/uploads`, and files the agent writes to `/mnt/session/outputs/` can be downloaded with the Files API. Microsoft Foundry (hosted on Anthropic) does not list Managed Agents for the Files API.